**Where in my Python file should the worker's `.run()` go relative to the MCP connection block?**

Put it inside the `async with` block that holds the MCP session, so a single session stays open for as long as the self-hosted Claude Managed Agents (beta) worker runs. `EnvironmentWorker` comes from `anthropic.lib.environments` and takes the client plus `environment_id`, `environment_key`, `workdir` and `tools`:

```python
async with (
    streamable_http_client(MCP_SERVER_URL) as (read, write, _),
    ClientSession(read, write) as mcp_session,
    AsyncAnthropic(auth_token=environment_key) as client,
):
    await mcp_session.initialize()
    listed = await mcp_session.list_tools()
    mcp_tools = [async_mcp_tool(tool, mcp_session) for tool in listed.tools]
    await EnvironmentWorker(
        client,
        environment_id=environment_id,
        environment_key=environment_key,
        workdir="/workspace",
        tools=lambda env: [*beta_agent_toolset_20260401(env), *mcp_tools],
    ).run()
```

Create the `workdir` (`/workspace` in this code) beforehand, because it has to exist when the worker starts.